A developer building a mystery-novel drafting tool has started writing retry code: when a safety classifier declines a request, the code resends it to a different Claude model. His server runs self-hosted Claude Managed Agents with `inference.provider` set to `anthropic`, the Claude API.

With that provider, server-side fallback already addresses the case. Another Claude model can answer a request that a safety classifier declines, and the server requests this by default, with no setting to turn on.

Three conditions matter for his design. Agents that pin an inference region with `inference_geo` are the exception: the server doesn't request fallback for them. Anthropic, rather than the developer, chooses the fallback model, and it might be less capable than the one the agent names. Finally, fallback exists only with `anthropic`; with every other inference provider, a declined request ends the turn with a refusal.